**Glob on Windows and Ctrl+V on Linux (Claude Code 2.1.332)**

Glob, a search tool in Claude Code, became faster in large local folders on Windows machines with 6 or more CPUs in version 2.1.332: folders are walked in parallel, and a search stopped at its time limit now lists what it found. On Linux, the same release improved the Ctrl+V message, which names the package to install (`wl-clipboard` or `xclip`) when images can't be read from the clipboard.